**Where a Claude-made Android widget keeps its data**

Claude for Android can build a home screen widget from a chat request, such as a water tracker or a checklist. The feature is in beta on the Pro, Max, and Ultra plans. Counts, lists, and other things a user enters into such a widget are saved only on the device where they were entered. They don't sync to other devices and aren't in backups.

Some events erase the entries of any widget. Moving to a new phone loses them, and so does deleting the widget or its artifact. Signing out, having a session end, uninstalling Claude, or clearing its storage has the same result. Entries also disappear when the user disconnects or turns off an app the widget uses, or asks Claude to change which services or actions the widget uses.

Two further events depend on how the widget was built. A connected app is a connector linked to Claude, and a scheduled task is a recurring run that Claude sets up for content such as a morning digest. If the widget uses either one, switching to another account or organization erases the entries. If it uses a connected app or a scheduled task's data, taking back its access under Permissions erases them too.

The widget and its entries recover differently after a sign-out. When the user signs back in to the same account within 30 days, the widgets usually return by themselves, without what was entered. Otherwise the user opens each widget in Artifacts, taps "Allow" if asked, and chooses it again on the home screen.